**Three internal MCP servers: tickets, wiki, inventory. Do they get separate addresses behind a Claude Platform MCP tunnel?**

Yes. Each of them would be an upstream MCP server, the term that MCP tunnels (research preview) use for an MCP server running in your private network that the proxy routes to. Every upstream is exposed as one subdomain under your tunnel domain, so your three servers get three subdomains.

The proxy, Anthropic's routing component in your tunnel stack, picks the upstream from the request's hostname. It also validates that upstream IPs fall within an allowed range.

"Upstream", "routed MCP server" and "tunneled MCP server" all refer to the same thing.